The Claude Code error reference, at code.claude.com/docs/en/errors, is a lookup of the runtime errors that Claude Code displays. For each message it explains what the error means and how to recover. It also covers what to check when responses seem off even though no error appeared. Installation problems are outside its scope: `command not found` and TLS failures during setup belong to the separate "Troubleshoot installation and login" page.